The Activity Feed and user content have different key requirements in Anthropic's Compliance API. The Activity Feed, which returns organization-wide activity events from `GET /v1/compliance/activities`, accepts any key that carries `read:compliance_activities`. User content is narrower: claude.ai chats, files, projects, and session transcripts are retrieved with a Compliance Access Key, created in claude.ai, that holds `read:compliance_user_data`. A Console Admin API key (`sk-ant-admin01-...`) works with the Activity Feed but doesn't reach those content endpoints.